**My wrapper adds `prefix_mismatch_behavior` to every Claude call, even ones with thinking turned off. Those calls return 400. Why?**

The setting isn't accepted when thinking is off. On the Claude API, `thinking.block_binding.prefix_mismatch_behavior` is a beta setting, enabled by the header `thinking-binding-controls-2026-08-01`, that chooses what happens when a returned thinking block fails the prefix check because `system`, `tools`, or earlier messages changed. If thinking is `"disabled"` or `"between_tools"`, both of which count as off, sending the setting produces a 400 error on every model, so switching models won't help. Have your wrapper attach it only to requests with thinking on, for example `"adaptive"` thinking on Claude Opus 5.6, and omit it from the rest.